**`failed` without a `current_value`: what it says about your store**

When a Security posture entry from the Compliance API has `status` `failed` and a `null` `current_value`, and your newest stored activity is missing or is not `control_failed`, the store lacks an attestation as Failed. You act once when `status` moves off `failed`. A related gap appears when an `attestation` is present but you hold no activity, or only ones older than `attested_at`. The daily check marks both Look into and sends them to the placeholder rules, which cover records standing in for what a source lacks.